Automations.app's AEO & AI Overview Optimizer, a plugin in the Claude marketplace with 16 Agent Skills for AEO and Google AI Overviews, states its own limits in its listing: "Written guidance only; no built-in network client or telemetry." By that description, the plugin consists of written guidance, and it includes neither a network client nor telemetry of its own.